**Response timeouts on proxies and load balancers for Claude Desktop on 3P**

The response timeout on a proxy or load balancer limits how long that hop waits for a response. For Claude Desktop on 3P (third-party), set it longer than the slowest complete response, and do so on every proxy and load balancer on the LLM gateway route. If a proxy's response timeout is shorter than the response takes, the proxy ends the request with its own error, such as `504`.